Why might `grep -r pattern .` return lines from a file that Claude Code was told not to read? The command never names the file, and commands of that kind, like scripts that open files themselves, can get past Read and Edit deny rules when no sandbox blocks them. Those rules, set in `permissions.deny`, reach Claude's built-in file tools and certain Bash commands, with `cat .env` as one example. Anyone who needs the restriction enforced by the operating system should turn on the sandbox in Claude Code.